A turn that reports `"end_turn"` as its `stop_reason.type` may still have been refused in Claude Managed Agents (beta on the Claude API and Claude Platform on AWS). The reverse gap exists too, because `stop_details` is `null` on every non-refused turn and can be `null` on a refused one. The reliable rule is that a value of `"refusal"` in either `stop_details.type` or `stop_reason.type` marks the turn as refused. Both fields are on the `session.status_idle` event, sent when the turn ends and the session becomes idle.